**A 400 error when the last message has the assistant role**

If a Messages API request to Claude Opus 5.5, Claude Sonnet 5.5, Claude Fable 5.1, or Claude Haiku 5.5 ends with a message whose role is `assistant`, the response is a 400 error. Writing the start of Claude's reply this way is called assistant-message prefill, and none of those four current models supports it. The single model that takes a prefilled request is Claude Haiku 4.5, a legacy model with the ID `claude-haiku-4-5`. Claude Haiku 5.5 shares the Haiku name but not this ability.